The discover-brand agent, one of five agents in the Brand Voice plugin in the Claude marketplace, autonomously searches enterprise platforms. What it looks for is brand-related documents, transcripts and design assets. Its description says to use it when the user wants to build brand guidelines but doesn't know where the materials are.